**A 2560x1440 display and 1280x720 screenshots**

A desktop running at 2560x1440 can be shown to Claude as 1280x720 images, because the two sizes have matching proportions. Matching the display's aspect ratio is one of two sizing rules for a driver built on the beta computer toolset, `BetaAbstractComputerToolset20260801`, in Anthropic's TypeScript or Python SDK. The other is consistency: once a session begins, every full screenshot keeps that size. Constants make both rules visible in TypeScript:

```typescript
const SCREENSHOT_SIZE = { width: 1280, height: 720 };
const DISPLAY_SIZE = { width: 2560, height: 1440 };
```